Visitors walk up to a national park's information kiosk roughly every twenty minutes. Each question goes to Claude Sonnet 5.6 with a 50,000-token trail guide, and the developer finds that the reusable copy of the guide has lapsed before the next person arrives.

Prompt caching on the Claude API has two time-to-live (TTL) options: 5 minutes, which is the default, and 1 hour. The 1-hour duration exists for cases where 5 minutes is too short, and writing to it costs more.

Claude Sonnet 5.6 prices per million tokens (MTok):

| Item | Price | 50,000 tokens |
| --- | --- | --- |
| Base input | $2 | $0.10 |
| 5-minute write | $2.50 | $0.125 |
| 1-hour write | $4 | $0.20 |
| Cache hit | $0.10 | $0.005 |

With twenty-minute gaps, a 5-minute entry expires between visitors, while a 1-hour entry is still there to be read.